The reading order that Anthropic recommends for prompting a Claude model has two stages. First comes the model's own prompting page, such as "Prompting Claude Sonnet 5.5," which describes where that model behaves differently and what to change in your prompt. Second come the general techniques: general principles, output and formatting, tool use, thinking, agentic systems and capability-specific tips. Migration considerations form a separate part, covering what to change in prompts written for earlier generations.